An inventory assistant for warehouses runs on message threads, which are append-only conversations stored by the API. The developer intends to leave auto-summarizing off at first, add it when a shift's chat gets long, and adjust the cutoff along the way.

Threshold compaction (beta) has to be in place from the start. The `compact_20260112` edit and two beta headers, `message-threads-2026-08-12` and `compact-2026-01-12`, go on every request of the thread, beginning with the create request. These are fixed fields, so they must stay identical throughout, and that covers `trigger`, the token level at which the summary is written. On a thread the edit needs `pause_after_compaction` set to `true` and no `instructions`.

Enabling it early changes nothing for short chats, because below the trigger the thread works as usual. This applies on the Claude API, Claude Platform on AWS, and Claude in Microsoft Foundry.